SDK and automated environments can authenticate Claude Code with claude.ai without running `/login`. The steps are to create an OAuth access token with `claude setup-token` and then place it in the environment as `CLAUDE_CODE_OAUTH_TOKEN`. If the machine also has keychain-stored credentials, the token in the variable wins over them. Putting it in project or local settings accomplishes nothing, as the variable isn't honored there; a shell export is shown instead.

```bash
export CLAUDE_CODE_OAUTH_TOKEN="token-from-setup-token"
```